**Managed MCP servers** is the area of Claude's Enterprise Admin Console where an admin adds a Google MCP server, such as BigQuery, for Claude Desktop on third-party inference. The console is at claude.ai under **Organization settings**, and the area sits on the **Connectors** page under **Desktop 3P**. Clicking **Add → Blank** opens a new entry; the admin fills in its fields and then clicks **Save changes**.